**How to ask Claude for an audiobook with the Audible connector**

These steps follow the Audible connector's listing in the Claude marketplace, found at https://claude.com/marketplace/plugins/audible.

1. **Add the connector.** Open the Audible listing and select "Add to Claude." The link opens in a new tab.

2. **Pick an angle for the request.** The listing names genre, mood and topic as ways to ask, and it leaves room for anything else that comes to mind. A listener might ask for a mystery (genre), for something calming before sleep (mood), or for a book about the history of navigation (topic).

3. **Ask for recommendations or previews.** The connector is meant for getting audiobook recommendations and audiobook previews from Audible. Recommend is the only tool shown on its listing.

4. **Check your region before settling on a title.** Anyone outside the United States should know that, according to the listing, results may redirect to their local marketplace. Which audiobooks are available also differs from region to region.

As an example, a listener outside the United States might ask for a lighthearted travel story for a long drive. That request combines a mood with a topic, which the listing allows. When following the results, this listener may land in a local marketplace, and the audiobooks available there can differ from those available in another region.